At a logistics firm, an IT administrator's script that posts to Zoom Team Chat has started failing with `Invalid access token`, and he wants to know what to check. The error-codes reference in the team-chat skill of the Zoom plugin, a partner-built Claude plugin in the anthropics/knowledge-work-plugins repository, lists three common causes for this auth error.

The first is the wrong token type: a bot token used for a user API, or a user token used where a bot token is expected. The second is missing scopes, meaning the token lacks permissions that the call needs. The third is a token that has expired or been revoked. He can go through them in turn: confirm that the token type matches the API being called, check that the required scopes are present, and verify that the token is still valid.